After a move off Amazon Bedrock, a finance team still receives its Claude invoice from AWS and sees no change in AWS commitment retirement, but the billing channel switches from native AWS service to AWS Marketplace. Engineers can go on authenticating with AWS IAM and SigV4 signatures, although the SigV4 service name becomes `aws-external-anthropic`. This combination of continuity and change describes a migration to Claude Platform on AWS, the offering in which Anthropic operates the stack.